The `/explore-data` skill of Anthropic's data plugin (anthropics/knowledge-work-plugins) includes four table-level metrics in its data profile: the total row count, the column count with a breakdown of types, the approximate table size if metadata makes it available, and the date range coverage, taken from the min and max of date columns. The skill says to present the profile as a clean summary table grouped by column type, namely dimensions, metrics, dates and IDs.